**Project instructions and project files on import**

Project instructions and project files are handled differently when Claude Desktop on third-party (3P) imports an export file from another device and the user has confirmed that the file is their own. Claude uses the project instructions only after the user accepts them. The project files are copied by the import into a new folder for each project.